# Locating plugin marketplaces through the Plugins API

Plugins in a Claude Enterprise organization live in marketplaces. Some marketplaces belong to the organization, and others are personal marketplaces owned by individual members. Marketplaces are created, connected to a repository and deleted in claude.ai, but the Plugins API can read them with an Enterprise Admin API key. The API is not offered to Claude Platform (Claude Console) organizations or to organizations with HIPAA readiness enabled.

`GET /v1/organizations/plugin_marketplaces` returns both kinds of marketplace, newest first (`created_at` descending). Two filters narrow the result. `owner_type` accepts `organization` or `user`, and `source` selects by where the content comes from: `manual`, `github`, `gitlab` or `public_git`. The `limit` parameter takes a value from 1 to 1,000. The call needs the `read:plugins` scope.

The listing is where marketplace IDs come from. An ID is what you use to filter the plugin list by marketplace or to upload a plugin into one, and the listing supplies it even for a marketplace that is still empty. The library marketplace is the exception: it stays out of the list until something has been created in it for the first time, whether in claude.ai or through the API.

With the Python SDK, iteration handles pagination, requesting further pages as the loop needs them:

```python
client = anthropic.Anthropic()

for marketplace in client.organization.plugin_marketplaces.list(owner_type="organization"):
    print(f"{marketplace.id}: {marketplace.name}")
```

Once an ID is known, `retrieve` fetches that single marketplace through `GET /v1/organizations/plugin_marketplaces/{marketplace_id}`, again under `read:plugins`:

```python
marketplace = client.organization.plugin_marketplaces.retrieve(
    "marketplace_01Lp8uM5qS1yG6tV3aW4kQ7r"
)
print(f"name: {marketplace.name}")
```